To derive its base URL, the `AnthropicGoogleCloud` client in the TypeScript package `@anthropic-ai/google-cloud-sdk`, which serves Claude Models on Google Cloud (Anthropic managed), needs a GCP project id. Left without one, and without a `baseURL`, it works the id out lazily from the caller's Google credentials no later than the first request. Developers who want to state the id explicitly export `ANTHROPIC_GOOGLE_CLOUD_PROJECT` or pass the `project` option.

```bash
export ANTHROPIC_GOOGLE_CLOUD_PROJECT=my-gcp-project
```